For a game studio's build helper, a developer wants the console to show only what the agent says. At the moment it debug-prints every event from a Claude Managed Agents session, and the useful words are buried. In the Rust SDK's beta Managed Agents stream, the agent's words arrive in the `AgentMessage` event. Its `content` is a list of blocks of type `BetaManagedAgentsAgentMessageContentBlock`, so the code loops over `message.content`, picks out each `Text` block and reads `block.text`.

```rust
use anthropic::types::beta::sessions::events::{
    BetaManagedAgentsAgentMessageContentBlock as Block,
    BetaManagedAgentsStreamSessionEvents as Event,
};

match event {
    Event::AgentMessage(message) => {
        for block in message.content {
            if let Block::Text(block) = block {
                println!("{}", block.text);
            }
        }
    }
    _ => {} // other events
}
```

Here `event` is one item read with `stream.try_next().await?`. The `if let` skips any block that is not text.